**Q: Claude Code gave me the invalid key error with extra text about a line break. Should I assume the server revoked my key?**

No. This message says nothing about revocation, because the API never received the key. When "Invalid API key · Fix external API key" continues with a description like this one, the block happened locally:

```text
Invalid X-Api-Key header value from ANTHROPIC_API_KEY: it contains a line break at character 41 (120 characters on 2 lines).
```

Claude Code spotted a character that an HTTP header can't carry, here a line break at position 41, and halted the request before sending anything. Such characters usually come from pasting a credential out of a document or chat. Correct the value stored in `ANTHROPIC_API_KEY`.